**Q: I hardcoded 1024 as the vector width for anything from Voyage AI. Which models break that assumption?**

On default settings, only `voyage-4-nano` does. It defaults to 2048 dimensions, with 256, 512, and 1024 also available. The dimension is the count of numbers in each embedding vector.

Most Voyage AI embedding models, including `voyage-4-large`, `voyage-4`, `voyage-multimodal-3.5`, and `voyage-context-4`, default to 1024 and also support 256, 512, and 2048. Your constant holds for them until someone chooses another size.

Three models offer 1024 and nothing else: `voyage-finance-2`, `voyage-law-2`, and `voyage-multimodal-3`. Voyage AI by MongoDB is an outside provider that Claude Platform developers can use, as Anthropic has no embedding model.